A data scientist whose machine is set up for Python wants her model to look into her team's repositories. Some colleagues have `uvx` installed and others only have `pip`, so she needs instructions for both.

Python-based Model Context Protocol (MCP) reference servers, such as the Git server that reads, searches and manipulates Git repositories, can be started either way. `uvx` is the recommended option:

```bash
uvx mcp-server-git@2026.11.27
```

With `pip`, it takes an install and then a run:

```bash
pip install mcp-server-git==2026.11.27
python -m mcp_server_git
```

Both routes pin an exact version, written with `@` for `uvx` and `==` for `pip`. The current version is on the package's PyPI page, the pin should be updated when a security fix is released, and it does not cover dependencies.